**`CLAUDE_CODE_SUBAGENT_MODEL_FORCE`**

`CLAUDE_CODE_SUBAGENT_MODEL_FORCE=1` changes how Claude Code chooses models for agent team teammates. With it set, neither the model named in your spawn prompt nor the `model` in a subagent definition applies. Every teammate's model comes from `CLAUDE_CODE_SUBAGENT_MODEL` when that is anything other than `inherit`, and from the lead's current model otherwise. It requires Claude Code v2.1.257 or later, and agent teams themselves are experimental.